Fatima organizes an internal learning day. Her colleague finished a new exercise about preparing renewal briefings, but when she reads the list that participants choose from, it isn't there, and she's been sending people the folder path in chat.

The exercise is a breakout, the name Anthropic's agent-sdk-workshop repository gives to an agent built for one use case, and it is missing from the breakout index. That index is a table titled "Pick a breakout" in `02-breakouts/README.md`. Listing a new breakout is a manual edit: open `02-breakouts/README.md` and add a row for it to that table. In the process for adding a breakout, this step comes after the breakout's own README is written and before the final round of testing, so Fatima's colleague should add the row now.